A dynamic workflow in Claude Managed Agents (beta) is a program written by the session's agent. The program runs many agents in phases and combines their results. The server executes it in the background as one workflow run, which you can follow. The agents in the run come from one of two places: the workflow defines them, or it picks them from a list that you give.